A Claude user in Manchester believes that Anthropic has fallen short of its online safety duties and isn't sure an ordinary support chat is the right place to say so. A dedicated route exists. UK users can report non-compliance with UK OSA duties by following the instructions on the "Report a concern" page. It covers illegal content safety duties, content reporting obligations, freedom of expression and privacy, and Anthropic's use of proactive technology in breach of its Terms of Service.

Other regions have their own pages. "Designated point of contact for users in the EU" explains how to find the single point of contact under the DSA. "Report a Concern: Australian DIS Standard compliance" gives Australian users instructions for reporting non-compliance with the DIS Standard and describes the eSafety Commissioner's role and functions.